**Letting `mcp-publisher` sign with a Google KMS key**

Before `mcp-publisher` can use Google KMS for file-based (HTTP) login to the official MCP Registry, currently in preview, two things must be in place. One is an Ed25519 signing key, made with algorithm `ec-sign-ed25519` and purpose `asymmetric-signing` inside a global keyring of your project. The other is credentials the tool can sign with, called Application Default Credentials, which you enable with `gcloud auth application-default login`.

```bash
MY_PROJECT="myproject"
MY_KEYRING="mykeyring"
MY_KEY_NAME="mykey"

gcloud auth login
gcloud config set project "${MY_PROJECT}"
gcloud kms keyrings create "${MY_KEYRING}" --location global
gcloud kms keys create "${MY_KEY_NAME}" --default-algorithm=ec-sign-ed25519 --purpose=asymmetric-signing --keyring="${MY_KEYRING}" --location=global
gcloud auth application-default login
```